A finance director at a logistics company keeps getting asked how the firm's prepaid cloud discounts are doing. The company runs on three cloud providers, and she would like to ask questions in ordinary sentences without clicking through charts.

Archera is listed in the Claude marketplace on claude.com as a connector for this job. It connects Claude to a company's commitment portfolio on AWS, Azure and Google Cloud. That portfolio is the set of cloud commitments the company holds, such as Reserved Instances, Savings Plans and Committed Use Discounts. According to the listing, the connector lets a user plan, analyze and act on those commitments in plain language, without opening a dashboard.

To set it up, she opens the Archera page at https://claude.com/marketplace/plugins/archera and selects "Add to Claude".